**Is there an approved list of tags for Claude prompts?**

Someone labeling a block of content in a Claude prompt may wonder whether the label must come from a formal standard. It does not. The author can make up any descriptive name, for example `records`, `data` or `sales_records`, and place it in angle brackets before and after the content. These custom labels are XML tags, and in prompting Claude their names are not bound by an official XML specification, although a specific name tends to serve better than a vague one.